**A URL-based MCP server that Claude Code skips**

You add a JSON entry with a `url` for a Model Context Protocol (MCP) server, the server does not load, and this message appears:

```
MCP server "<name>" has a "url" but no "type"; add "type": "http" (or "sse" / "ws") to this entry
```

The cause is that Claude Code interprets untyped entries as stdio servers, which makes this one misconfigured. Adding a `type` field set to `"http"`, `"sse"`, or `"ws"` addresses the error.